Birders who describe a sighting to an identification app wait while Claude weighs plumage, range and season. The developer has been filling the pause with rotating canned lines such as "Comparing field marks...", which have no link to what Claude is considering.

Streaming thinking summaries on the Claude API can replace them. The app shows a summary of Claude's thinking as it arrives, and then the answer. Thinking is the reasoning that Claude does before it answers. It comes in `thinking` blocks, so the interface can put the summary in one area and the `text` answer in another. What users read is a summary of the reasoning, and the label should say so.

With adaptive thinking on a model such as `claude-sonnet-5-6`, Claude thinks when the request calls for it. An easy sighting may bring no `thinking` block, so the screen has to handle going straight to the answer.